A hobbyist developer has Claude building the web interface for a side project and finds the screens forgettable. She wonders whether anyone has published prompt text aimed at the visual side of an app.

One example is `prompts/FRONTEND_AESTHETICS_GUIDE.md` in Anthropic's GitHub repository `anthropics/riv2025-long-horizon-coding-agent-demo`. This prompt guide makes the claim that "targeted prompting dramatically improves Claude's frontend generation," without naming a model version. It is divided into prompt sections, and it says that each one "can be used to generate more interesting frontend outputs," so she can borrow any of them for her own prompt.

She should know the repository's status before relying on it. It was built for the AWS re:Invent 2025 demo and is now archived: the code is provided as-is for reference, with no further updates, bug fixes or security patches.